An engineering manager, Rafael, sees two security jobs on his team's release checklist and wants to cut one. A developer has already mapped what attackers can reach in the product, so he asks whether the vulnerability hunt can be skipped.

In the Claude Security plugin for Claude Code, these are different jobs. A scan looks for vulnerabilities. An attack surface analysis, run with `/claude-security:attack-surface-analysis`, doesn't replace a scan, because it looks for other things:

* Code that the default configuration reaches but no default feature uses
* Sensitive code reachable before login or without any user action
* Combinations of options that silently turn off a security feature

The analysis proposes changes that shrink the attack surface, meaning the parts of the project that an attacker can reach. To look for vulnerabilities, Rafael's team still needs a scan, such as `/claude-security scan my branch` for the changes on a branch.